**Q: I'm new to Claude for Foundation Models. Where does my credential go in Swift, and can I just paste an API key into the app?**

In Claude for Foundation Models, the beta Swift package that serves Claude through Apple's Foundation Models framework on the OS 27 betas, you set the credential with the `auth:` parameter of `ClaudeLanguageModel`. There are three modes: `.appAttest(clientID:)`, which is recommended, `.apiKey`, and `.proxied(headers:)`, which routes through your own backend.

```swift
ClaudeLanguageModel(name: .sonnet5, auth: .appAttest(clientID: "clid_..."))
ClaudeLanguageModel(name: .sonnet5, auth: .apiKey("..."))
```

A pasted key works and is useful while you iterate in the simulator. Don't release with it, though, because a key bundled in a shipping app can be extracted. Switch to `.appAttest` or `.proxied` before you ship, since the app carries no key in either mode.